A real-estate listing tool runs on a GKE cluster that has a DNS cache on each node. After the developer blocks internet access for the agent's commands, the pods that run them stop starting, and the `worker` log names `169.254.20.10`.

In self-hosted Claude Managed Agents, a sandbox in `egress.mode: closed` won't start on any Kubernetes cluster if it can reach a DNS server on its own node. The logged address belongs to NodeLocal DNSCache.

Turn NodeLocal DNSCache off. It can answer at the cluster DNS address too, so that address in the log may have the same cause. On Azure Kubernetes Service (AKS), turn off LocalDNS, found at `169.254.10.10` and `169.254.10.11`. Afterward, bring any `gke.dns` value in `cma-values.yaml` in line with the new setup. A line such as this one described the cache and no longer matches:

```yaml
gke: {dns: nodeLocalCache, kubeDnsUpstreamIP: <address>}
```